A regular Claude API key, with the prefix `sk-ant-api03-...`, authenticates calls to Claude models on the Claude API. It does not authenticate calls to `/v1/compliance/*`, the Compliance API's endpoints. Those calls use one of two other key types: a Compliance Access Key (`sk-ant-api01-...`) or an Admin API key (`sk-ant-admin01-...`).